**Claude's response was cut off by `max_tokens` while a server tool call had no result. I use async tools. Do I append the response and continue like normal?**

No, leave that response out of `messages`. In the Claude Messages API, this applies when a response has a `server_tool_use` or `mcp_tool_use` block with no result and its `stop_reason` is something other than `pause_turn` or `tool_use`. The value `max_tokens` is one example.

Leaving a response out has a prompt caching side effect. A late result (a follow-up result for an async call reported as running) normally goes at the end of `messages` and usually changes nothing cached. After a response that you leave out, it can invalidate the cache from the previous result on.